**Which API paths does the Claude Managed Agents data handling status actually apply to?**

Three endpoints are covered:

- `/v1/agents`
- `/v1/sessions`
- `/v1/environments`

For these, Claude Managed Agents (beta) is not eligible for zero data retention (ZDR) and not eligible for HIPAA. The ZDR status has one exception, which is self-hosted Managed Agents under Legacy ZDR. The HIPAA status applies across all Managed Agents sub-features, permission policies included. It also helps to know that sessions are stateful resources, so their transcripts stay in place until you delete them.